**How do I see which files are stored through the Claude API?**

*I'm new to this. I've uploaded a handful of PDFs and lost track of them. Is there a call that shows what's there?*

Yes. Send `GET /v1/files`, the Claude API's List Files endpoint. The reply holds a `data` array in which every element is a FileMetadata object, meaning a description of one file (its ID, name, MIME type, size and so on). The reply also has a `next_page` field, a cursor you use to ask for more results when they don't fit in one response.

```bash
curl https://api.anthropic.com/v1/files \
    -H 'anthropic-version: 2026-10-21' \
    -H "Authorization: Bearer $ANTHROPIC_API_KEY"
```

Loop over `data` to see your files, and check `next_page` to find out whether more remain. A null value means you have them all.